The asset-comps skill in Anthropic's anthropics/life-sciences repository limits bullets in the drug competitive map that its synthesis phase produces. They may appear in three places only: the "Other programs" lists, Gaps and Sources. Each bullet runs one or two sentences, and bullets are never nested. The skill also tells Claude not to split one drug's description into labelled parts such as "Efficacy:", "Safety:" or "Limitations:", and this holds whether the parts are written as bullets or as one-line paragraphs.